A novelist drafts chapters in NotePlan on his MacBook and likes to understand how his software works before installing anything. Looking at a plugin that would connect his notes app to Claude, he asks a plain question: where does the work on his notes actually happen?

The Claude marketplace listing for Noteplan, an MCP server that provides tools for interacting with the NotePlan app on macOS, gives a one-sentence answer: "All operations run locally on your device." The statement is the listing's own, and it concerns the operations of the Noteplan server. The word "all" takes in everything that the listing says the server does, including reading and editing notes and tasks, searching notes, managing calendar events and reminders, and organizing folders, spaces and tags. For the novelist, the device in question is his MacBook.